**Timeline of a discover-brand run**

The discover-brand skill, part of Tribe AI's Brand Voice plugin for Claude Cowork, gives Claude a numbered workflow for finding a company's brand materials on connected platforms. These are its steps through the presentation of results.

**Step 0, orientation.** Claude is to describe the Search, Analyze, Generate guidelines and Save stages, say that searching usually takes a few minutes depending on the number of connected platforms, answer any questions and wait for the user to confirm.

**Step 1, settings.** When `.claude/brand-voice.local.md` exists, it supplies the company name, enabled platforms, standard or deep search depth, a max sources limit and locations under "Known Brand Materials". The fallback when it is absent is all connected platforms and standard depth.

**Step 2, coverage check.** Claude validates which platforms are actually connected.

**Step 3, scope.** A single brief question, rather than a questionnaire, settles the platforms to search (default: all connected), the choice between including Gong and Granola transcripts or searching only documents, and known locations to prioritize.

**Step 4, delegation.** The discover-brand agent is launched through the Task tool and receives the company name, enabled platforms, search depth and any known URLs or locations to check first. On its own, it runs Broad Discovery (parallel searches across platforms), Source Triage (categorizing and ranking sources), Deep Fetch (retrieving and extracting from top sources) and Discovery Report (structured output with open questions).

**Step 5, presentation.** After the agent returns, Claude is to present its report with a summary of total sources found and analyzed, key brand elements discovered, any conflicts between sources, and open questions requiring team input.